Partial tool output can disappear during cleanup on the Claude Messages API. Suppose an async tool call's last entry in `messages` is a progress update (a `running` result with output such as `120 of 228 tests done so far`) and Claude has no response after it. To end the call early, the application overwrites that entry and doesn't append another. The update's text survives only if it's copied into the replacement, which is the `failed` result.